Priya's fleet mixes x86_64 servers, Arm servers and a few machines that use the musl C library. She is preinstalling the two programs that Claude Desktop runs on a Linux host for SSH remote sessions, the remote server and Claude Code, and needs to know which download suits which machine.

Two commands on each host give the answer:

```bash
uname -m
ldd --version
```

For the remote server, the build is `linux-amd64`, or `linux-arm64` where `uname -m` prints `aarch64`. The C library makes no difference here, since glibc and musl hosts take the same build.

For Claude Code, the library does matter. Priya picks `linux-x64`, or `linux-arm64` on aarch64. Where `ldd --version` names musl, she picks `linux-x64-musl` or `linux-arm64-musl`. A musl Arm host therefore gets `linux-arm64` for the remote server and `linux-arm64-musl` for Claude Code.